A small team runs a story-writing website with thousands of subscribers, all served through one organization on the Claude API. The founder worries about a single subscriber who misuses the tool and asks what could happen to everyone else.

The concern is valid. Anthropic ties every request to the calling organization, so subscribers' requests arrive under the website's organization. Without user profiles, the usage of one end customer (a customer who uses Claude through the company's product) can lead to a restriction or a ban on the whole organization.

User profiles address this risk. The team creates one user profile per subscriber and sends that profile's ID with each request it makes for the subscriber. A restriction or a ban can then apply to that one user profile instead of the entire organization.